A restaurant-booking tool built on the Model Context Protocol (MCP) sometimes finds two branches with the same name and has to ask the diner which one they meant. Its author, Priya, planned to push a question from the server down the open response stream.

On the Streamable HTTP transport at revision 2026-07-28, a server does not send JSON-RPC requests of its own. Servers on versions `2025-03-26` through `2025-11-25` could do so on SSE streams, but this revision forbids it. The replacement is Multi Round-Trip Requests (MRTR).

Whenever Priya's server needs something from the client, whether sampling, elicitation or roots, it answers the pending call with an `InputRequiredResult`. That result holds `inputRequests`, which describe what is needed. For the branch question, she places an `elicitation/create` entry in `inputRequests` and returns that in place of the final booking result.